A mistyped tool name in the `toolPolicy` of a managed MCP server matches no tool on that server. An administrator of Claude Desktop on 3P can find such names by looking at the diagnostic report, which lists each one. The check has three conditions: the app is version 18.19841.0 or later, the server is connected at the time, and the server entry's `transport` is something other than `policy-only`, since the report doesn't examine those entries.